**Can I pick one Claude model and never touch the integration again?**

*Client wants a fixed-price, no-maintenance build on the Claude API. Realistic?*

Budget for some upkeep. Anthropic retires older Claude models on a regular basis as safer and more capable ones are launched, and its current reason for deprecating and retiring models is to ensure capacity for new releases. An application that relies on a Claude model might therefore need an occasional update to keep working, because requests to a retired model fail. Tell the client that the chosen model might be retired at some point, and that when it is deprecated the usage has to move to its recommended replacement or another active model before the retirement date.